`output_config.effort` is the setting to lower on Claude Opus 5.5 in place of disabling or budgeting thinking. At every effort level the model returns HTTP 400 for `thinking: {type: "disabled"}`, with a message beginning `"thinking.type.disabled" is not supported for this model.`, and for `{type: "enabled", budget_tokens: N}`, where the message names `"thinking.type.enabled"`. Claude Opus 5.6 and Claude Sonnet 5.6 return those 400s as well, including on Amazon Bedrock, and they reject `thinking: {type: "between_tools"}` too. Omit `thinking`:

```json
{
  "model": "claude-opus-5-5",
  "max_tokens": 1024,
  "output_config": {"effort": "low"},
  "messages": [{"role": "user", "content": "Classify this ticket."}]
}
```